Writing an on-call guide for a ferry-booking assistant, an engineer gets stuck on one box: when a call leaves the server, who looks at it first, Google or Anthropic? The answer decides where a night-shift responder should start looking.

The assistant uses Claude Models on Google Cloud (Anthropic managed), where Google Cloud handles access. Every request arrives at Google Cloud's gateway, `claude.googleapis.com`, which does three things in order:

1. It checks the Google Cloud credentials, an OAuth 2.0 access token in the `Authorization: Bearer` header.
2. It checks that the caller holds the IAM permission that this request needs, and returns HTTP 403 if the caller doesn't.
3. It forwards the request to Anthropic.

Anthropic validates the request after that handoff. The guide can therefore list identity first, permission second, and Anthropic's validation of the request last.